**Q: We have a house rule that new endpoints ship with an integration test, but Code Review never mentions it when someone forgets. How do I teach it our rules?**

Write the rule in `REVIEW.md` at your repository root. That file gives Claude Code's Code Review instructions for reviews alone, and it can list rules you want flagged on every pull request:

```markdown
## Always check

- New API routes have an integration test
- Log lines don't include email addresses, user IDs, or request bodies
- Database queries are scoped to the caller's tenant
```

The agents that find issues and those that verify them receive these lines alongside the default review guidance. After merging the file, protect your default branch, since some `REVIEW.md` instructions need the root file on a protected default branch.